**Q: Does Anthropic publish example Claude Code mods I can learn from? And are they officially supported?**

Examples exist, but support doesn't come with them. A mod is a plugin of JavaScript or TypeScript event handlers, called hooks, that changes how Claude Code looks and behaves. Anthropic shares sample mods in the `claude-code/mods` directory of the `anthropics/claude-code-playground` repository on GitHub. Every sample is a complete plugin, and its README says how it was built. The repository shares them as they are, without support.

A sample mod runs with your permissions, like any other mod. To see what one does before you load it, list its hooks and calls: clone the repository, then run `claude plugin validate` on the mod's directory in your shell.